**Fill in the blanks: retrieving a file that an Agent Skill generated**

The Python SDK code below has five gaps. Assume that `response` came from a Claude Messages API request using the `pptx` Agent Skill (Anthropic's pre-built PowerPoint Skill) with the `code_execution_20260521` tool, and that `Path` and `tempfile` are imported.

```python
file_id = (A)
for block in response.content:
    if block.type == (B):
        if block.content.type == (C):
            for output in block.content.content:
                file_id = output.file_id

if file_id:
    output_path = Path((D)) / "renewable_energy.pptx"
    file_content = client.files.download(file_id=file_id)
    file_content.(E)(output_path)
```

**Answers**

(A) `None`. The variable stays empty until a generated file turns up, and the later `if file_id:` guard skips the download when none did.

(B) `"bash_code_execution_tool_result"`. This is the type of the content block at the top of the nesting. The name mentions Bash because the code execution tool hands the Skill's code to its Bash sub-tool.

(C) `"bash_code_execution_result"`. It sits one level down, in `block.content`. Its own `content` holds the third level, the `bash_code_execution_output` items, and each of those supplies a `file_id`.

(D) `tempfile.gettempdir()`. The presentation lands in the system temp directory under the name `renewable_energy.pptx`.

(E) `write_to_file`. The Files API call `client.files.download` returns the content, and this method writes it to the chosen path.

One condition applies to (B) and (C): these are the result types that current code execution tool versions return, and the loop is written to parse those.